A missing scope doesn't always produce the same status on the Claude Admin API's beta IP allowlist endpoints. An Enterprise Admin API key without the needed scope gets a plain 403, as does a linked account whose role can't manage the allowlist. An access token without `org:admin` gets 404, along with requests lacking `anthropic-beta: admin-ip-allowlist-2026-10-22`, credentials for the wrong organization type, individual Claude Console accounts and organizations that can't use the endpoints. Absent, invalid or workspace-scoped credentials get 401, and so do those created for a parent organization and not in one of its organizations.